Halfway through a debugging conversation, a user of a coding assistant connects her issue tracker. The developer wants this one conversation to gain the new tools without editing the saved setup that every other customer shares.

UpdateSession in Claude Managed Agents (beta) does this. A request to `POST /v1/sessions/{session_id}` can change `agent.tools` or `agent.mcp_servers`, the tools and MCP servers available in that session. The change is a session-local override, so it applies to this session rather than to the saved agent configuration, which has its own call, UpdateAgent.

One condition applies: the session must be `idle` for this update. The app should therefore hold the change until the session is `idle` and then send it. In Python the method is `client.beta.sessions.update`, and the SDK adds the `managed-agents-2026-04-01` beta header.